**Which Claude for Legal plugin handles deals and which handles contracts**

Deal work such as closing checklists, disclosure schedules, board minutes, written consents, post-close integration, entity compliance tracking and M&A diligence in a table with a citation per cell belongs to the `corporate-legal` plugin in Claude for Legal. Contract work sits elsewhere. Cancel-by alerts from a renewal register, tracing of amendments, summaries for stakeholders, routing of escalations, and review of NDAs, SaaS subscriptions and vendor agreements against a playbook all come from `commercial-legal`.